Choosing among Claude's artifact templates starts with what you want to hand to other people. A mockup, prototype, one-pager, landing page, or other visual comes from the Design template. A presentation drawn from a report, your notes, or the current chat, which you then edit and present inside Claude, comes from Slides. A document that you, your team, and Claude write together in real time comes from Docs. To have new decks and designs carry your own colors, fonts, and components, have them use a design system.